**Why didn't the Anthropic Terraform provider retry after a server error? Most HTTP clients I've used retry those automatically.**

That behavior is deliberate. After a server error or a dropped connection, the Anthropic Terraform provider (`anthropics/anthropic`) doesn't retry most create requests, because a retry could make a duplicate object. A failed response doesn't prove that the create failed: the object might already exist even though Terraform never recorded it in state, which is Terraform's record of the objects it manages. Sending the request a second time could then leave you with two copies. Check for the object yourself, and import it into state if you find it.